A prospective client who has sent in financial documents can be shown what was reviewed and told that a full proposal is now being prepared from the information they provided. Anthropic's Claude for Financial Advisors plugin handles both in one template. The reviewed files and accounts are named in plain English, in wording such as "your 401(k) statement and brokerage account export," under the heading "What We Received." The statement about the proposal appears under "What Happens Next." Both headings belong to the prospect-intake skill's "What to Expect" template.